**Text exports work, but the chart image fails**

Dmitri's sales dashboard renders inside Claude. Saving a table as CSV works, but saving a chart as a PNG throws an error containing `Invalid params for ui/download-file`. His image string begins with `data:image/png;base64,`.

The dashboard is an MCP App, an MCP server's interactive UI, which saves files with `app.downloadFile` (`@modelcontextprotocol/ext-apps` 1.1.2 or later). That error text means the request was malformed. Causes include a `blob` that isn't standard base64 and an item without a `uri`. The `blob` field carries binary data and must have no `data:` prefix, so Dmitri strips it in his TypeScript view script:

```ts
const blob = dataUrl.split(",")[1];
await app.downloadFile({
  contents: [
    {
      type: "resource",
      resource: { uri: "file:///chart.png", mimeType: "image/png", blob }
    }
  ]
});
```

Here `dataUrl` is his original string. He also confirms that every item has a `uri` ending in a name and an extension.